**Q: I moved to Claude Opus 4.6, and now it reads half my project and chases side research before doing anything. My old prompt says to be very thorough. What changed?**

Claude Opus 4.6 explores more up front than previous models did, and the tendency is strongest at higher settings of `effort`, the Claude API parameter that guides thinking depth. That early work frequently pays off in a better final result. The side effect is that the model might collect extensive context or follow several research threads nobody asked for. Your thoroughness instruction was written for a model that needed the push, so tune it for Claude Opus 4.6: make blanket encouragement more targeted and remove over-prompting.